Ravi left the company last month, yet the daily build summary that he asked Claude for still appears in the team channel each morning. Chloe, who took over his QA duties, wonders whether something is broken and whether anyone can turn the summary off now.

Nothing is broken. The summary is a routine, the recurring work that Claude Tag runs on a schedule. A routine keeps running even if the person who set it up leaves the channel or the organization. Anyone still in the channel can pause or stop it.

If the team values the summary, Chloe can leave it alone and it continues. If not, she names it in a message:

```
@Claude stop the daily build summary.
```

She could also ask Claude to pause it while the team decides.